The "Reconciled" line in the close packet states the scope of a Xero close. Anthropic's month-end-prep skill, part of the Small Business plugin, tells Claude to word it as "Xero (ledger: bills, invoices, and bank transactions for the month)." The wording tells an accountant who reads the packet that the register was put together from documents plus bank lines and was not exported from Xero as one report.